**Q: We'd love a Zoom Team Chat bot that summarizes conversations. I figure adding a language model is basically the same design as a regular bot with one extra call, so there's nothing special to plan for, right?**

Not according to the partner-built Zoom plugin in Anthropic's knowledge-work-plugins repository. The sample comparison in its Team Chat skill does point to the LLM-enhanced bot, a bot that uses a large language model, when you want summarization or assistant behavior, and it calls that shape a good reference for prompt assembly and response shaping. It attaches a warning, though: an LLM-enhanced bot "requires stricter latency and fallback design." Response time and fallback behavior therefore need more careful planning for this shape.